The SDK span is the middle layer when an application calls the Claude API through the Anthropic SDK with SDK tracing set up. Make the SDK call from inside one of your own OpenTelemetry spans, and your span contains the SDK span, which in turn contains the API span. All three must go to the same observability platform for it to show a single trace. Because the SDK writes `traceparent` with your application's propagator, an application on B3 or another non-W3C propagator also has to add the W3C trace context propagator.